# Comparison: The Controls That Bound the Sentry Triage Agent

Anthropic's Sentry triage quickstart (claude-quickstarts, `managed-agents/sentry`) limits its scheduled Claude Managed Agent with several controls. Each governs something different.

| Control | What it governs | Setting in the quickstart |
|---|---|---|
| `allowed_hosts` | What shell commands in the sandbox can reach | `allowed_hosts: []` |
| `allow_mcp_servers` | The platform's own connection to declared MCP servers | `allow_mcp_servers: true` |
| OAuth grant | What the user approved on Sentry's consent screen | **Inspect Issues & Events** and **Seer** only |
| `mcp_toolset` | Which MCP tools the agent can use | Fail-closed, four tools enabled |

## The network pair

Both network settings apply under `networking.type: limited`, and they are separate switches. With an empty `allowed_hosts`, `bash` has no network, so the MCP tools are the only path to Sentry. Removing `allow_mcp_servers` closes that path too, and the session fails with `mcp_egress_blocked_error`.

## The permission pair

The Sentry token is kept in a vault, the Managed Agents store for credentials, but that does not narrow what the agent may do. Its reach is whatever the grant and the enabled tools permit, and the quickstart keeps both read-only. Because the toolset is fail-closed, a tool that Sentry adds later does not show up.

## Rules for handling credentials

The quickstart's `skill.md` adds instructions for whoever performs setup. Claude Code owns the credential of its Sentry plugin, and the vault owns the scheduled agent's credential. Claude Code's credential files must never be inspected or copied, and a Sentry token must never go into `.env`, the shell environment or the agent prompt.